**Q: Long web pages take up a lot of my Bedrock agent's context. Can I cap how much a fetch brings in, and does the cap cover PDFs?**

You can cap text, but the cap does not reach PDFs. The Anthropic Terraform provider's `anthropic_beta_bedrock_agent` resource, a Managed Agents agent on Amazon Bedrock, has an optional `max_content_tokens` Number in the `web_fetch` entry of `tools.agent_toolset_20260401.configs`. It is the maximum number of tokens of fetched text content included in context, counted per call. Binary content such as PDFs falls outside it. The value below is only an illustration:

```terraform
tools = [{
  agent_toolset_20260401 = {
    configs = [{ web_fetch = { max_content_tokens = 5000 } }]
  }
}]
```